Messages API requests on Claude Platform inherit their workspace from the credential they carry. Each credential type supplies it differently:

- CLI sign-in uses the active CLI profile.
- A federation token whose rule covers several workspaces uses `workspace_id` from the federation token exchange.
- A credential for more than one workspace uses the `anthropic-workspace-id` header.
- A Developer API key for one workspace uses its scope.

Companies offering Enterprise Frontier Safeguards (EFS) need to get this right, since a request sent through the wrong workspace can succeed with no EFS applied.